Plain untyped dictionaries hold the tools, conversation and tool output in an astronomy club's observation-log agent. Its maintainer, adding check-in nudges in Python, wants proper annotations and a working starting point for the request.

Anthropic's quiet-agent example for the Claude API calls `client.beta.messages.create` and annotates its lists with the Python SDK's beta types:

```python
tools: list[BetaToolParam] = [...]
messages: list[BetaMessageParam] = [
    {"role": "user", "content": "Find out why app.py fails at startup."}
]
results: list[BetaToolResultBlockParam] = []
```

`BetaToolParam` describes tool definitions, `BetaMessageParam` the conversation entries, and `BetaToolResultBlockParam` the `tool_result` blocks gathered on each step. The request sets `model="claude-opus-5-6"` and `max_tokens=16000`. It also passes `thinking={"type": "adaptive", "display": "updates"}` to get progress updates, and lists two betas: `thinking-display-updates-2026-08-18` and `mid-conversation-system-clear-at-2026-08-21`, the second for reminders that last until the next user message.